An `input_json_delta` holds one fragment of a tool call's arguments in a Claude Messages API stream. It travels inside a `content_block_delta` event:

```json
{"type":"content_block_delta","index":1,"delta":{"type":"input_json_delta","partial_json":" Francisc"}}
```

A fragment can be an empty string or can stop in the middle of a word. Join the `partial_json` strings for the same `index` in arrival order to recover the full input, here `{"location": "San Francisco, CA"}`. The deltas are strings, while the final `tool_use.input` is always an object.